`/brief daily` is the daily brief mode of the `/brief` skill in Anthropic's legal plugin, found in the anthropics/knowledge-work-plugins repository. It produces a morning summary of everything a legal team member needs to know to start the day. To build it, Claude checks five kinds of source for legal-relevant items: email, calendar, chat, the CLM (contract lifecycle management system) and the CRM (customer relationship management system). Each of the five is checked only if it is connected.